**How do I keep a linked product from running up our Claude bill, and can I back out later?**

As a customer in Anthropic's linked billing beta, where a product built on the Claude API bills your usage to your Claude Platform organization, you have two controls. You can set a monthly spend limit for each product you link, and you can unlink at any time. Anthropic cautions that the limit isn't exact, so don't treat it as a precise cap. Progress toward the limit is measured at list prices, which is the basis to keep in mind when you choose the monthly amount for a product.